# Textbook passage: SDK packages, streams and regions across the move from Bedrock

Anthropic's SDK packages for Amazon Bedrock and for Claude Platform on AWS follow a pattern: in most languages the word "bedrock" in the package name gives way to "aws". Bedrock has two integrations, `bedrock-mantle` (Messages API) and `bedrock-runtime` (Converse and InvokeModel), and they mostly share one package.

| Language | Amazon Bedrock | Claude Platform on AWS |
| --- | --- | --- |
| Python | `anthropic[bedrock]` | `anthropic[aws]` |
| TypeScript | `@anthropic-ai/bedrock-sdk` | `@anthropic-ai/aws-sdk` |
| C# | `Anthropic.Bedrock` | `Anthropic.Aws` |
| Java | `com.anthropic:anthropic-java-bedrock` | `com.anthropic:anthropic-java-aws` |
| Rust | `anthropic --features bedrock` | `anthropic --features aws` |
| PHP | `anthropic-ai/sdk` | `anthropic-ai/sdk` |
| Ruby | `anthropic` | `anthropic` |

The pattern has exceptions. PHP and Ruby keep their package names. Go has two Bedrock paths, `github.com/anthropics/anthropic-sdk-go/v2/bedrock` for `bedrock-mantle` and `github.com/anthropics/anthropic-sdk-go/bedrock` for `bedrock-runtime`, and both lead to `github.com/anthropics/anthropic-sdk-go/v2/aws`. Programs on `bedrock-runtime` may also have been written against the AWS SDK. The platform-specific client for Claude Platform on AWS is in beta.

A new package is only part of the change. Claude Platform on AWS streams responses as SSE (server-sent events), the same as the Claude API. A C# service coming from `bedrock-mantle` already received SSE, whereas one coming from `bedrock-runtime` received AWS EventStream and moves to a different format.

Region availability is defined differently as well. Both Bedrock integrations run where the Amazon Bedrock regions list in the AWS documentation says they do. Claude Platform on AWS is available in all AWS commercial regions.